Designing the sign-in screen for a hotel TV app, Sofia wants to know what words belong on it and what the guest does next. The Zoom plugin's OAuth guide describes this moment in Zoom's Device Authorization Flow, where authorization happens on a second device. The TV tells the user to go to zoom.us/activate and displays the `user_code`, a code that Zoom returned earlier. The guide's sample wording is "Go to zoom.us/activate" and "Enter code: ABC-DEF".

Its example prints both values from Zoom's device-code response:

```javascript
console.log(`\nGo to: ${verification_uri}`);
console.log(`Enter code: ${user_code}\n`);
```

The guest then opens that URL on a phone or computer, types in the code and clicks "Allow". Sofia's screen therefore has two things to present clearly: the address and the code.